# If I leave it blank, what do I get?

For several inference settings on a self-hosted Claude Managed Agents server, the result of omitting the setting depends on another choice.

| Setting left unset | Situation | Result |
| --- | --- | --- |
| `inference.region` | `bedrock` | The Region found by the AWS SDK's default chain |
| `inference.region` | `vertex` | Not allowed, because the location is required |
| `inference.project_id` | `vertex` | Allowed only if the Google credential names a project |
| `inference.model_id_prefix` | `bedrock` with `invoke_model` | `us.anthropic.` |
| `inference.model_id_prefix` | `bedrock` with `messages` | `anthropic.` |
| `inference.thinking_binding` | `anthropic` or `bedrock` | `true` |
| `inference.thinking_binding` | `gateway` | `false` |

**Google Cloud.** With `vertex`, `CMA_INFERENCE__REGION` is a location in Google Cloud's Agent Platform, and `CMA_INFERENCE__PROJECT_ID` is the project that calls are made in.

**Amazon Bedrock.** `inference.api` starts at `invoke_model`. Changing it to `messages` selects the Claude in Amazon Bedrock (`bedrock-mantle`) endpoint and moves the default prefix, the text placed before each model ID. The server's AWS role must change with it, taking `bedrock-mantle:CreateInference` in place of `bedrock:InvokeModel` and `bedrock:InvokeModelWithResponseStream`. An unset `inference.list_models` means `true`: the server reads Bedrock's lists of Claude models, so agents can use one released after the server was.

**Earlier thinking.** `inference.thinking_binding` controls whether calls carry the `thinking.block_binding` field and the `thinking-binding-controls-2026-08-01` beta. On `gateway` it applies only with `format: anthropic-messages`. Override the default in two cases. Enable it when your model gateway forwards the field and the beta. Disable it when turns fail because the provider or gateway refuses them. A refusal doesn't always fail the turn, because the server resends some refused calls without the field and the beta.